A file's header shows which license applies to it in the anthropics/terraform-provider-anthropic repository. HashiCorp's copyright header means the Mozilla Public License 2.0. The Go Authors' copyright notice marks code adapted from the Go standard library, and that library is under a BSD 3-Clause license. Where a header names no other license, the Apache License, Version 2.0 applies, which is the project license of the Anthropic Terraform provider.